An event-planning app shows a live activity feed while an agent organizes a conference. The developer sees the main agent's messages there, and wants to know where the activity of its venue and catering helpers goes.

Claude Managed Agents (beta) separates activity into session threads, each a context-isolated event stream. The agent that the session runs reports in the primary thread, and that thread is the session-level event stream his feed already reads.

Other threads appear at runtime. When the main agent delegates to a subagent, an additional thread is spawned, and subagent threads can be listed and streamed. A workflow run, in which the server executes a program that runs many agents in the background, also creates threads, and each can be read. To show a helper's detailed activity, his app streams that helper's thread alongside the primary one.